`jwks`, `check_jti` and `max_jwt_lifetime_seconds` are optional body fields of the Claude API's beta Create Federation Issuer endpoint (`POST /v1/organizations/federation_issuers`), which registers an OIDC issuer for workload identity federation. Anthropic's example request leaves all three out:

```json
{
  "issuer_url": "https://token.actions.githubusercontent.com",
  "name": "github-actions"
}
```

The example response then shows `jwks.type` as `discovery`, meaning signing keys are resolved through OIDC discovery, and `check_jti` as `true`, meaning single-use replay protection is enforced for assertions that carry a `jti` claim. Both values are the defaults.